Before changing a Claude API application to save money, it helps to know four things as measured values: whether the cache is being hit, what already goes through the batch tier, whether input or output dominates, and where spend clusters by model, key and workspace. The hit rate is `cache_read_input_tokens` compared with uncached input. Apart from the tier, key and workspace splits that Claude Enterprise organizations lack, all of this can be read from Usage and Cost Analytics API reports.